**Q: After redirects, our download links end in a long query string. Is it harmless to report as is, and to derive the saved filename from it?**

Clean it up first, for both uses. With the Claude API's browser use tool (`browser_toolset_20260801`), the `url` in a download event (an entry in the `state_changes` array of a `browser_state` block) is rendered into text Claude reads. That URL comes from the remote server, and after redirects it often carries signed credentials in its query string.

Strip any query parameters you don't want in Claude's context, so that what you report looks like `https://example.com/pricing/price-list.csv`. Sanitize the URL before reporting it and before using it in a filesystem path. The API's quoting and its 4,096-character limit still leave the value untrusted.